**The Flutter package archive said one version and the files inside said another. Which numbers were they?**

The filename of the local Flutter package archive indicated `2.4.0`, while `pubspec.yaml` and the changelog content inside it referenced `2.3.10`. This mismatch is recorded in the Video SDK Flutter troubleshooting notes of the Zoom plugin, a partner-built Claude plugin for planning, building and debugging Zoom integrations that lives in Anthropic's knowledge-work-plugins repository on GitHub. The observation appears in a file named `deprecated-and-contradictions.md`, which lists problems seen in freshly crawled docs and reference pages and in that local archive. The notes report the disagreement between the two version numbers without declaring either one to be the true version of the package.